The head of legal at a publishing house has spent years refining the wording of her team's letters and worries that an AI tool will swap it for boilerplate. She is deciding whether it is worth uploading her templates while setting up the ip-legal plugin from the anthropics/claude-for-legal repository.

Sharing them is how she keeps her wording in use. In the plugin's cold-start interview, its first-run setup, the practice documents a user shares feed five skills: /cd, /takedown, /oss, /portfolio and /clause. The interview states that "the skills reuse your templates, enforcement triggers, and portfolio data directly instead of defaulting to generic forms." The documents in question include a cease-and-desist template, an enforcement playbook, an open source policy, a portfolio list and standard IP clauses, and she can provide them as pasted text, file paths or Drive links.